**Checking where a spend limit increase request stands and which period it has**

A spend limit increase request in the Claude API is either waiting for a decision (`"pending"`), granted (`"approved"`) or refused (`"denied"`). Code that branches on those three strings reads them from the `status` field. The time span is likewise one of three strings, `"daily"`, `"weekly"` or `"monthly"`, and it is found in `period`. Both sit at the top level of the `SpendLimitIncreaseRequest` object.